**Does `networkPolicy.egress.mcpServers` go under `gateway.config` with the other tunnel settings, and when do I even need it?**

It's a top-level value in the Claude Enterprise MCP tunnel Helm chart, so it doesn't go under `gateway.config`. You need it when the chart's egress policy is on: a server that you add a route for must also appear in this list.

Look at the list's current contents before editing. The first entry ends the default rule that allows all pods in the release's namespace. If the list is empty today, your existing MCP servers may be relying on that default, so add them along with the new server. If the list already has entries, add the new server and keep what's there.